A bot has opened a pull request that moves one of Ingrid's dependencies from 0.9.0 to 1.0.0. She runs release engineering for a booking platform, usually merges such updates on sight, and wonders whether this one needs a human.

It does. The dependency is the AWS SDK package in Anthropic's TypeScript SDK repository (anthropic-sdk-typescript). Version 1.0.0, released on 2026-10-21, added support for the new API version 2026-10-21, and that item was listed both as a feature and as a breaking change, meaning a change that may require existing code to be adjusted.

Ingrid should route the update through review and testing before merging. A team that needs API version 2026-10-21 should use 1.0.0 or later, since that release introduced support for it.